An account director reads every machine-drafted proposal, and he would like a second opinion on the chosen customer stories and prices to happen before the drafting starts.

Claude Managed Agents (beta) allows an advisor entry in a coordinator's `multiagent` config, the roster of its team. In the Claude Cookbook multiagent recipe of May 3, 2026, the roster holds three specialist subagents plus one entry of the form `{"type": "advisor", "model": ...}`, with the advisor model defaulting to `claude-opus-5`.

The advisor is not an agent. It has no tools and can't be spawned or messaged. The coordinator calls its advisor tool mid-turn, the platform shows that model the conversation so far, and the guidance comes back into the turn. The recipe's coordinator prompt says to consult the advisor before writing, to check the case-study picks and the pricing framing against the prospect's priorities.